**Troubleshooting Briefing: No Idle Notice from multi-agent-swarm**

The multi-agent-swarm plugin for Claude Code alerts a coordinator when an agent becomes idle. The work is done by `hooks/agent-stop-notification.sh`, which reads `.claude/multi-agent-swarm.local.md`. The script exits 0 in each case below, so a missing notice can have any of three causes.

**The settings file is absent.** The script's first test is for the file, and it returns immediately when there is none.

**The `enabled` field is not `true`.** Each frontmatter field (a `key: value` line between the `---` markers) is read with `grep` and `sed`. String fields get an extra stage that removes surrounding double quotes, a technique that the ralph-loop plugin's hook also uses. The `enabled` pipeline has no such stage:

```bash
COORDINATOR_SESSION=$(echo "$FRONTMATTER" | grep '^coordinator_session:' | sed 's/coordinator_session: *//' | sed 's/^"\(.*\)"$/\1/')
ENABLED=$(echo "$FRONTMATTER" | grep '^enabled:' | sed 's/enabled: *//')

if [[ "$ENABLED" != "true" ]]; then
  exit 0
fi
```

**The coordinator's tmux session does not exist.** The notice goes to the session named in `coordinator_session`, and only when `tmux has-session` finds it:

```bash
NOTIFICATION="🤖 Agent ${AGENT_NAME} (Task ${TASK_NUMBER}, PR #${PR_NUMBER}) is idle."

if tmux has-session -t "$COORDINATOR_SESSION" 2>/dev/null; then
  tmux send-keys -t "$COORDINATOR_SESSION" "$NOTIFICATION" Enter
  sleep 0.5
  tmux send-keys -t "$COORDINATOR_SESSION" Enter
fi
```

When all three checks pass, the script sends the text with an Enter, pauses for 0.5 seconds and sends Enter again. With the sample values `agent_name: auth-implementation`, `task_number: 3.5`, `pr_number: 1234` and `coordinator_session: team-leader`, the `team-leader` session receives "🤖 Agent auth-implementation (Task 3.5, PR #1234) is idle."